**I wrote "Never read .env" in my CLAUDE.md. That's enough to guarantee Claude Code won't open it, right?**

No. `CLAUDE.md` is a file of guidelines that the model reads. Claude follows them nearly every time, but it's permitted to conclude that a guideline doesn't fit the situation. When "nearly" won't do, move the rule into a hook, a deny rule or a managed setting, which Claude Code (the harness around the model) applies itself.

`Never read .env`, `Always run the formatter after editing` and `Don't touch the migrations folder` are all candidates for that move. Not everything should be enforced, though. `Prefer named exports` has many legitimate exceptions, so a preference like that remains in `CLAUDE.md`.